Moving to a new cluster is one of the occasions when setup has to run once more for an MCP tunnel stack in Claude Enterprise that Argo CD deploys with your own certificate authority (CA). The others are replacing that CA, losing the Secret the setup component created, and changing the tunnel ID or domain at the sync that fixes a wrong value. Each time, the method is one full sync with `setup.skip: false`, followed by a return to `setup.skip: true`.